Eager to show progress, the new hire on a restaurant menu-description tool opens a branch to shorten the prompt, the first Claude API saving that came to mind. Nobody has checked whether the prompt is where the money goes.

Sizing comes before editing. From the token profile, the breakdown of spend across prefix, tools, loop, media and output, he lists every lever that applies, such as caching, batching, input hygiene, or effort and model choice. He then gives each a ceiling, the most it could save, so the shortlist can be ordered. All of this happens before code is touched.

Presentation matters as well: an estimate must never look the same as a measurement. Dollar ranges labeled `measured` require usage and cost reports, app-side logs or a reported bill support percentages, and a code read supports only relative buckets.